**Q: Are `hmmer` and `foldseek` in Claude Science two ways of running the same homology search?**

They are not. The two skills search on different things and against different databases.

`hmmer` works from sequences and profiles. It runs phmmer, hmmscan, hmmsearch and jackhmmer against Pfam, UniProtKB and Reference Proteomes, and Claude Science lists it for domain identification and remote homology.

`foldseek` searches by 3D structure instead of sequence. Its coverage is AlphaFold DB, PDB100, ESMAtlas and CATH, and its purpose is finding structural homologs that a sequence search would miss. Both are Python toolkits that Claude can load as skills.